The `CLAUDE.md` of the knowledge-wiki quickstart in `anthropics/claude-quickstarts` sets a rule about the saved outputs of `distill_documents_into_knowledge_wiki.ipynb`. Anyone editing the folder to commit a change should leave those outputs alone. They record a real run, so they should be neither regenerated nor hand-edited to match later source changes. A user who runs the notebook for themselves runs it as normal.